To see how Claude Opus 5.6 reads a café's chalkboard menu, a developer encodes the photo by hand and pastes a huge string into a terminal command. Every new photo means repeating the chore.

The `ant` CLI removes that step. `ant messages create` takes the request as YAML in a heredoc, and an `@` prefix on a file path auto-encodes a binary file as base64:

```bash
ant messages create <<'YAML'
model: claude-opus-5-6
max_tokens: 1024
messages:
  - role: user
    content:
      - type: image
        source:
          type: base64
          media_type: image/jpeg
          data: "@./vision-example.jpg"
      - type: text
        text: What is in the above image?
YAML
```

Testing another local JPEG only takes a different path after the `@`. For a menu photo that is already online, the `source` shrinks to two lines: `type: url`, and a `url` with the picture's address.